After a release that revised a tool definition and reworded the system prompt, a real-estate listing assistant costs more per conversation. The developer starts comparing old and new Claude API request bodies by eye, hunting for the difference.

Claude Platform has a feature for this: cache diagnostics, which shows where a request's prefix diverged. The prompt cache matches byte for byte through tools, system prompt and messages in that order, so one differing spot invalidates all content after it.

The routine has two steps. After any change that invalidates the cache, check that cache reads have not fallen. If they have, use cache diagnostics to locate the point of divergence. Should it point to something like a timestamp in the system prompt, the developer moves that text to the end of the newest user turn.